**Claude Sonnet 5 in Claude Code**

Claude Sonnet 5 became the default model in Claude Code, Anthropic's agentic coding tool, with version 2.1.197. It arrived with a native context window of 1M tokens and promotional pricing of $2/$10 per Mtok (million tokens) that ran through August 31. Getting access required updating Claude Code to 2.1.197. A follow-up change came in 2.1.201, after which Claude Sonnet 5 sessions no longer used the mid-conversation system role for harness reminders.